**Questions and answers about Whenever for Claude**

*Which address does the Whenever plugin connect to?*
It connects to mcp.whenever.dev. The connection is made by a connector, the component of the plugin that links to that address.

*How many connectors come with the plugin, and what are they called?*
There is one. The connector has the same name as the plugin, Whenever, and it is the only entry in the "What's included" part of the plugin's listing.

*What can someone do with the plugin?*
According to its listing, a user can build Whenever workflow automations and manage them, and can do both from Claude.

*Where is the plugin found?*
Whenever is listed among the plugins of the Claude marketplace, at https://claude.com/marketplace/plugins/whenever. The page offers an "Add to Claude" link that opens in a new tab.

*A colleague says "Whenever connects to mcp.whenever.dev." Is the colleague talking about the plugin or the connector?*
Strictly, the statement describes the connector, since the listing attaches "Connects to mcp.whenever.dev" to the item labeled Connector. Because that connector is included in the plugin for building and managing Whenever workflow automations from Claude, and the two share a name, the address belongs with the plugin as well.